**Q: Can Claude Fable 5.2 be the advisor when Claude Mythos 5.2 is doing the main work, or must both be the same model?**

Mixing those two is fine. With the advisor tool, which is in beta, the executor is the model running the request and the advisor is a second model named in the advisor's own `model` setting. A Claude Mythos 5.2 executor needs an advisor whose `model` is `claude-mythos-5-2` or `claude-fable-5-2`, and those are the only two choices.

When you migrate the executor from Claude Mythos 5, update the advisor's `model` at the same time. The same goes for a Claude Managed Agents agent that has an advisor: it holds a second model name to change.